**Which products can show up when I break artifact activity out by product? I'd like Claude Code on its own line.**

Claude Code has its own value, `claude_code`. On Get Artifact Activity, the Claude API's beta endpoint at `GET /v1/organizations/analytics/artifacts`, the `product` dimension covers the surfaces that create artifacts, and it has four values: `chat_cowork_unified`, `chat`, `claude_code` and `cowork`.

Send `group_by[]=product` to get rows per surface, or `filter[]=product:claude_code` to see Claude Code alone. One value comes with a condition: `chat_cowork_unified` is accepted as a `product` filter value only where Chat and Cowork unified is available. Confirm that it is available to your organization before you build a report around that filter.